**Q: New to this. What actually happens between a Zoom meeting starting and my app getting live media over RTMS?**

The Zoom plugin in Anthropic's knowledge-work-plugins repository describes the flow for Zoom RTMS (Realtime Media Streams) in five steps:

1. A meeting starts with RTMS enabled.
2. Your app receives the `meeting.rtms_started` webhook.
3. It connects to the Signaling WebSocket.
4. It connects to the Media WebSocket.
5. It receives live audio, video, transcript, chat and share data.

Note that two separate WebSocket connections are involved, with the Signaling connection coming before the Media connection, and that both follow the webhook.